**Setting up global instructions for Claude Cowork**

Global instructions, the standing brief that Claude references in every Claude Cowork session, are entered through Settings:

1. Open Settings in Claude and search for "instructions".
2. Select **Instructions for Claude**.
3. Write the brief and save it.

One exception changes which field to pick. If the search also lists a separate field named **Global instructions**, use that one for Cowork tasks.